**Moving from a blocking compaction loop to the async kind on the Claude API. Does my "no summary" branch need a rewrite?**

No. Background compaction (beta, header `compact-2026-09-04`) builds the summary while the conversation carries on, and it keeps the `stop_reason` check from the ordinary compaction loop. Only a response with `stop_reason` `"compaction"` holds a compaction block to swap in. With any other value there is no block, and your message history stays exactly as it was, with nothing trimmed. In Python, the guard looks like this, where `sent` is the number of messages the compaction request held:

```python
if summary.stop_reason == "compaction":
    history[:sent] = [{"role": "assistant", "content": summary.content}]
```

When the condition is false, the code touches nothing and the conversation continues on its full history.